**Which response shape comes back for Files and Skills in Ruby**

A raw HTTP request that carries `files-api-2025-04-14` or `skills-2025-10-02` still receives the older beta response shapes for Files and Skills. Ruby code that goes through the beta namespace of Anthropic's SDK gets something different after an upgrade: the generally available shapes, wrapped in `Beta`-prefixed classes under `Anthropic::Beta`. The reason is that anthropic-sdk-ruby 1.67.0 (2026-08-27) dropped those two header pins from `client.beta.files` and `client.beta.skills`, which aligned them with `client.files` and `client.skills`.

```ruby
# 1.67.0 and later: no skills-2025-10-02 header is sent
client.beta.skills.list
```